**Seventeen scopes or a spaced account name will not fit**

A request for 17 OAuth scopes exceeds what a workload authorization grant credential in Claude Managed Agents (beta) allows. The ceiling is 16 values within 512 characters, none of them reserved by Anthropic, and it applies to the `scope` field. An account identifier written as `acme prod` breaks a different rule: spaces are barred, only printable ASCII is accepted, and length stops at 256 characters. That second rule governs `aud_tenant` on the `wag` credential.